**Telling Claude which arguments a tool takes**

To describe one of their own functions to the Claude API, a Python developer states what it is called, what it does and which arguments it accepts. The Claude Cookbook customer service agent recipe from April 3, 2024 writes that as a dictionary:

```python
{
    "name": "get_order_details",
    "description": "Retrieves the details of a specific order based on the order ID. Returns the order ID, product name, quantity, price, and order status.",
    "input_schema": {
        "type": "object",
        "properties": {
            "order_id": {
                "type": "string",
                "description": "The unique identifier for the order.",
            }
        },
        "required": ["order_id"],
    },
}
```

The arguments form an object whose typed, described fields sit in `properties`, with mandatory ones named in `required`. That object is the `input_schema`, the third key beside `name` and `description`.